**Fix a typo, save a report, run the tests**

*New here. My agent needs to open a config file, change one value, save a summary file and run a test command. Which Claude Managed Agents tools cover that?*

Four built-in tools from `agent_toolset_20260401` map onto those steps:

- `read` reads a file from the sandbox filesystem, which opens the config.
- `edit` performs string replacement in a file, which changes the single value.
- `write` writes a file to the sandbox filesystem, which saves the summary.
- `bash` runs bash commands in a shell session, which runs the tests.

All four are enabled by default once the toolset is in the agent configuration, and those lowercase names are the ones to use in `configs` entries. Claude Managed Agents is currently a beta, with header `managed-agents-2026-04-01`.